**Q: My MCP server caps how many event subscriptions it will accept. What should it return when a client hits the cap, and can I tell them what the cap is?**

Return `ResourceExhausted` (`-32025`). The MCP Events extension proposal (SEP-3415, created 2026-10-05) defines this error for the case where a server-imposed limit or quota was reached. The number was provisional until the proposal's acceptance.

Details go in the error's `data` payload. `data.limit` names the limit that was hit, for example `"subscriptions"`. To report the ceiling, use `data.max`, which the server MAY include, so clients should not count on its presence. A minimal payload looks like this:

```json
{ "limit": "subscriptions" }
```